**Three values of `operation` on memory versions**

`operation` labels the kind of mutation that a memory version captures in Claude Managed Agents (beta). A memory version is the immutable `memver_...` snapshot recorded whenever a memory in a memory store is changed. The field takes one of three values:

- `created`
- `modified`
- `deleted`

Every memory version has this field. It also serves as one of the filters on ListMemoryVersions, the endpoint that lists the versions in a store.